A real-estate startup drafts property listings with the Claude API, and agents want them sooner. Its engineer tested several changes that add no cost and one configuration that is faster but more expensive. The fastest number came from the paid configuration, and she wants it alone on her summary slide.

That slide would hide what the other changes contributed. When a latency change that costs money has been measured, the report leads with two results side by side: the best at no more than today's cost, and the best within the team's cost limit. Each result shows seconds, quality, cost per task and how many runs stand behind it.

The first result shows what the changes give with no money added, and the gap between the two is what the extra dollars buy. She recommends one, says what would change that choice, and leaves the decision to the budget owner.